Organizing files, synthesizing research, or generating documents are long-running jobs that a person can delegate to Claude without using a command line or uploading files by hand. Claude reads the local files directly and carries out the steps, using the same agentic abilities found in Claude Code but presented visually. The feature is Claude Cowork. It requires a Pro, Max, Ultra, Team, or Enterprise plan and runs in the Claude Desktop app for macOS, Windows, or Linux, the last of which is in beta.